Your bucket stops working for Enterprise Frontier Safeguards (beta) customer-owned storage if any one of three things is deleted: the Amazon S3 bucket, its encryption key, or the roles that give Anthropic access. For that reason, having no automation that removes them is a prerequisite of the setup. The people to ask are the team in charge of the cloud account, and test accounts deserve particular attention because some of them run a cleanup job.